**Why string matching fails for conflict handling**

A handler that searches an error's `message` for a particular phrase is fragile, since the wording of that text can change. In Claude Managed Agents (beta), the dependable sign that a request clashes with a resource's present state is the HTTP status code. If an application updates an agent while passing a `version` that has gone stale, it should branch on status 409. The error type attached to that status is `conflict_error`.